Earning Expedia One Key rewards after researching a trip in Claude depends on the booking step. A traveler who has settled on a flight or hotel continues to Expedia to book it, and the rewards apply to bookings that are eligible. This handoff from planning in Claude to booking on Expedia is how the Expedia plugin for Claude, currently offered to US travelers, works.